**Worked example: an email agent on the Claude Agent SDK answers a customer request**

Anthropic uses a hypothetical email agent throughout "Building agents with the Claude Agent SDK" (September 29, 2025). This walkthrough follows one customer request through features the article proposes for that agent.

Before replying, the agent looks at related systems through Model Context Protocol (MCP) servers, which are standardized integrations to external services. It might call a tool like `get_asana_tasks` to learn whether someone has already been assigned to the request, and `search_slack_messages` to understand the team's context. Anthropic says these integrations work out of the box, and that as the MCP ecosystem grows, pre-built integrations let developers add capabilities quickly and concentrate on agent behavior.

Next come rule checks on the draft. An invalid email address produces an error. A separate check on whether the user has emailed that recipient before has a warning as its result.

If the reply uses HTML formatting, a screenshot goes back to the model for review. Are elements positioned and spaced properly (layout)? Do colors, fonts and formatting appear as intended (styling)? Is the information ordered and emphasized correctly (content hierarchy)? Does anything look broken or cramped (responsiveness)? The last question is harder to settle from one image, because a single screenshot carries limited viewport information.

Tone could be checked last. A separate subagent, meaning an agent with its own isolated context window, might judge whether the draft fits the user's previous messages. This is "LLM as a judge," in which another language model rates output on fuzzy rules. Anthropic warns that the method is generally not very robust and can cost a lot in latency, though it can help where any performance gain is worth that cost.